`cache_control` marks a cache breakpoint for prompt caching on the Claude API, and a thinking block can't carry it. A request that sets it there receives this error:

```text
messages.{i}.content.{j}.thinking.cache_control: Extra inputs are not permitted
```

Put `cache_control` on a later block. The thinking that comes before that block is cached with it, so the thinking block needs no breakpoint of its own.